After a bad afternoon, the operations lead at a food-delivery startup has three open tickets on the company's Claude Enterprise plugin tooling: blank plugin descriptions in an internal portal, failing uploads, and a plugin that refuses to be deleted. A developer proposes re-uploading every plugin to repair the data.

All three tickets can share one cause, an unavailable customer-managed encryption key, which is the key that the startup controls itself. Restoring the key clears every effect that its absence has on the Plugins API:

- `display_name`, `description`, `manifest_version`, `release_notes`, and `components` stop coming back as `null` because of the outage.
- Downloads, creates, version creates, and served-version changes stop returning `400` with `cmek_key_disabled` or `cmek_key_network_blocked`.
- Deletes of library marketplace plugins are no longer blocked.

The mass re-upload would not work, since version creates fail during the outage. The team should restore the key and then resend the failed writes.